**Manual (@claude review)** is the **Review runs** option that makes Claude Code Review run on request for a repository. Commenting `@claude review` on a pull request asks for a review, which needs write access to the repository. Commenting `@claude review always` does the same and also subscribes the pull request to reviews on later pushes, provided it isn't a draft or from a fork. The option suits high-traffic repositories where only specific pull requests are opted in, and teams that want reviews to begin once a pull request is ready.